**I told my team that fine-grained tool streaming is ZDR eligible, full stop. Was that accurate?**

Mostly, but you left out a condition. Fine-grained tool streaming (the Claude Messages API option that streams a tool's input unbuffered when the tool sets `eager_input_streaming` to `true`) is eligible for zero data retention, or ZDR, on `/v1/messages`. That eligibility comes with a qualifier: restrictions apply to Covered Models. A more exact statement for your team would be "ZDR eligible on `/v1/messages`, with restrictions for Covered Models." Keep this separate from availability. Every model offers the feature, yet that doesn't remove the Covered Models restrictions, so check whether the model you call falls in that group.